Texting a financial assistant, instead of working through an app, is the way users reach Rowan, the product Rocket Money built on Claude. The app underneath already handles spending tracking, subscription cancellation, bill negotiation and automated savings, and the assistant is layered over it. When Anthropic interviewed Rocket Money's Aaron Dignan and Chase Adams, text message was the channel in use, and a version of Rowan inside the app was described as coming soon.